**`cost_report`: daily cost data from the Admin API**

`cost_report` is the Cost API endpoint of Anthropic's Admin API, located under `https://api.anthropic.com/v1/organizations`. A GET request with `starting_at`, `ending_at`, `bucket_width` and `limit` returns daily costs. It needs an Admin API key (format `sk-ant-admin...`) from the Claude Console. The Claude Cookbook's Python example snaps both timestamps to the start of the day in UTC and caps `limit` at 31. Priority Tier costs are never included.

```python
from datetime import datetime, time, timedelta

days_back = 7
end_time = datetime.combine(datetime.utcnow(), time.min)
start_time = end_time - timedelta(days=days_back)
params = {
    "starting_at": start_time.strftime("%Y-%m-%dT%H:%M:%SZ"),
    "ending_at": end_time.strftime("%Y-%m-%dT%H:%M:%SZ"),
    "bucket_width": "1d",
    "limit": min(days_back, 31),
}
```